A row whose grade belongs to one model call and whose transcript belongs to a different call is a defect that a restart can introduce into a Claude app eval. The runner should never produce such duplicate-rep rows, and after a crash it should pass over precisely what was recorded before. Both follow from making resume idempotent at the (case, rep) key, the combination of test case and repetition.